**`TF_ACC` and the Anthropic Terraform provider's acceptance tests**

`TF_ACC` is the environment variable that enables acceptance tests in the anthropics/terraform-provider-anthropic repository. Setting it to 1 when invoking the test script turns them on:

```sh
$ TF_ACC=1 scripts/test
```

Acceptance tests for the Anthropic Terraform provider interact with real resources in the cloud, so a run with this variable set could incur fees.